A customer has demanded a formal corrective action report, and a supplier-quality manager asks for a draft. When it comes back, two of its eight sections are blank, and she wonders whether something failed. Nothing did. In Anthropic's Claude for Manufacturing plugin, the `root-cause-capa` skill answers requests such as "write the 8D" or "the customer wants a corrective action report". An 8D is a problem-solving report with sections D1 through D8. The skill drafts D1, D2, D3, D4, D5 and D7, and it deliberately leaves D6 and D8 empty. The reason is that those two steps need something to actually have happened, so they can't be written at drafting time. She gets six drafted sections to review, and the two empty ones wait until those events have taken place.